# How to add a line chart with the build-dashboard patterns

The `/build-dashboard` skill in the data plugin of Anthropic's knowledge-work-plugins repository draws its charts with the Chart.js library. These steps follow its line chart pattern.

1. **Add the container.** A `div.chart-container` holds an `h3.chart-title` and a `<canvas>` with an id.

```html
<div class="chart-container">
    <h3 class="chart-title">Monthly Revenue Trend</h3>
    <canvas id="revenue-chart"></canvas>
</div>
```

2. **Call `createLineChart(canvasId, labels, datasets)`.** The function gets the drawing context with `document.getElementById(canvasId).getContext('2d')` and returns `new Chart(ctx, {...})` with `type: 'line'`.

3. **Pass one object per series.** Each object supplies `label`, `data` and optionally `fill`. The function adds the styling, cycling through an array named `COLORS`:

```javascript
datasets: datasets.map((ds, i) => ({
    label: ds.label,
    data: ds.data,
    borderColor: COLORS[i % COLORS.length],
    backgroundColor: COLORS[i % COLORS.length] + '20',
    borderWidth: 2,
    fill: ds.fill || false,
    tension: 0.3,
    pointRadius: 3,
    pointHoverRadius: 6,
}))
```

4. **Review the fixed options.** The chart sets `responsive: true` and `maintainAspectRatio: false`, as the skill's bar chart also does. Interaction is `{ mode: 'index', intersect: false }`. The legend sits at the top with `usePointStyle: true` and `padding: 20`. The x-axis grid is hidden, and the y-axis uses `beginAtZero: true`.

5. **Check the units.** Tooltip labels and y-axis ticks both go through the skill's number-formatting helper `formatValue` with the format fixed at `'currency'`. A series measured in something other than money needs those two callbacks edited.